`jwks_polling_disabled: false` is the value that re-enables paused JWKS (JSON Web Key Set) polling for an Anthropic federation issuer. It is sent via the issuer update endpoint (POST) once the upstream JWKS endpoint is fixed. An OAuth caller cannot send it when the issuer backs a rule with any scope other than `workspace:developer` or `workspace:inference`. In that case a Console session must be used.

```
jwks_polling_disabled: false
```